**Once I've written a Zod schema for my MCP tool's input, don't I still need a separate TypeScript interface for the handler, plus my own checks inside it?**

You need neither in the pattern shown by the Node/TypeScript guide of Anthropic's mcp-builder skill, which covers v1 of `@modelcontextprotocol/sdk`. The parameter type is derived from the schema with `z.infer`, and the handler is annotated with that type:

```typescript
type UserSearchInput = z.infer<typeof UserSearchInputSchema>;

async (params: UserSearchInput) => {
  // Input validation is handled by Zod schema
}
```

`UserSearchInputSchema` is the Zod object that the sample tool passes as `inputSchema`. Because the schema handles validation, the handler works with parameters that have already been validated and uses values such as `params.query` directly in its API request.